**Q: What goes in the request body when the target of a Claude Tag Bundle is a whole Slack workspace instead of a channel?**

Two fields go in the body of the beta Claude Tag API's Attach Bundle request, `POST /v1/organizations/claude_tag/bundles/{bundle_id}/targets`. Set `type` to `"slack_workspace"`, and set `slack_workspace_id` to the workspace's identifier, a string of 8 to 64 characters starting with `slws_`:

```json
{
  "slack_workspace_id": "slws_<rest of your workspace id>",
  "type": "slack_workspace"
}
```

Replace the placeholder with your workspace's real identifier. After the call, the Bundle can be used in the workspace and in every channel in it. The workspace must be set up before you attach.